**If the webhook connection drops mid-session, is the work lost?**

*Sessions on our Claude Managed Agents self-hosted worker (beta) run long. I worry a disconnected delivery will cancel my Python handler and take the work item with it.*

Anthropic's sample handler separates the work from the request. It runs the queue-draining coroutine `run_queued_work()` as its own task, records that task in a set, and awaits it through a shield:

```python
inflight: set[asyncio.Task[None]] = set()

# inside the async handler
task = asyncio.create_task(run_queued_work())
inflight.add(task)
task.add_done_callback(inflight.discard)
try:
    await asyncio.shield(task)
except asyncio.CancelledError:
    return {"status": "shutting down"}, 503
```

With `asyncio.shield`, a delivery that drops or times out doesn't cancel the item. Canceling is reserved for the handler's `shutdown()` function, which cancels whatever is in `inflight`. The done callback removes finished tasks from the set.